**Q: I've got Python 3.11 on my laptop, and I figure any recent Python 3 will do for tau2-bench. Am I good to go?**

Python 3.11 does not qualify. The τ-bench setup guide for Anthropic's Picking the Right Model workshop lists three prerequisites for installing tau2-bench, Sierra's benchmark for agentic tool use. The first is Python 3.12 or 3.13, which is a hard requirement set by the project's `pyproject.toml`. The second is an `ANTHROPIC_API_KEY`, and the third is `git`. You can see which interpreter your shell is using with this check:

```bash
python3 --version
```

The reported version has to be 3.12 or 3.13 before you install.